Sensitivity label blocking in Claude Organization settings, an Enterprise plan feature for Microsoft Purview labels, is not the route for every deployment of Claude for Excel, PowerPoint, Word, and Outlook. An organization that manages the add-ins from the Enterprise Admin Console sets document access policies on the console's Office Agents page instead. An organization that connects through Amazon Bedrock, Google Cloud Vertex AI, Microsoft Foundry, an API key, or a gateway uses `access_policies` instead.